The Anthropic Economic Index connector gets a Claude user to the index's data in plain language. The user asks Claude a question and does not need to download a dataset or write analysis code. The data comes from the Anthropic Economic Index, Anthropic's measure of how AI is actually being used in the economy, and the connector is available in claude.ai.